**`console.serve` defaults to `true`**

`console.serve` decides whether a self-hosted Claude Managed Agents server serves its console. Because its default is `true`, a server whose settings never mention it serves the console. The matching environment variable is `CMA_CONSOLE__SERVE`. In the YAML settings file, which is `compose.config.yaml` on Docker Compose or the Helm chart's `server.config` value on Kubernetes, an edit is followed by a restart of the servers.